`break;` inside the type-guarded loop over `$message->content` limits the output to the first text block of a Claude response in the Anthropic PHP SDK. The loop passes over blocks whose `type` is not `'text'`, such as a leading `ThinkingBlock`, echoes the first match and then ends. Remove the `break;` and the same loop prints every text block in the response.

```php
foreach ($message->content as $block) {
    if ($block->type === 'text') {
        echo $block->text;
        break;
    }
}
```